**Can I send the self-hosted files beta on every request?**

*Our client talks to both the hosted service and a self-hosted Claude Managed Agents server. To keep the code simple, I'd like to always include `self-hosted-files-2026-12-09`. Harmless, right?*

It isn't harmless: the hosted service refuses that beta. Send `self-hosted-files-2026-12-09` exclusively to your own server.

Dropping it everywhere fails too, because a self-hosted server returns `400` for requests that upload, list, read, download, or use a file without it. Your client therefore has to decide by destination. Include the beta for file requests to the self-hosted server, where the Files API is in preview, and omit it whenever the request goes to the hosted service.